Before launch, a veterinary clinic chain's engineer goes through a checklist for an appointment-rescheduling agent built on Claude Managed Agents. One row reads "pick how the model reasons," and she can't find anywhere in the agent definition to fill it in.

That row can be deleted. An agent in Managed Agents has no `thinking` field, because Managed Agents sets the thinking configuration itself. The types that a Messages API request selects, such as `"adaptive"` or `"disabled"`, aren't a developer's choice for an agent.

What the agent gets depends on its model. Managed Agents normally applies adaptive thinking, in which Claude determines whether and how much to think. On Claude 4.5 models it applies extended thinking instead, where Claude thinks against a token budget, and that budget is fixed and can't be changed. Her checklist only needs to record which model the agent runs on.